# Anatomy of a deployment run object

Whenever a Claude Managed Agents scheduled deployment (beta) tries to start a session, the attempt is written down as a deployment run. The record exists whether or not a session came out of it, which lets you count successes and failures apart from the session lifecycle. Here is a failed one:

```json
{
  "type": "deployment_run",
  "id": "drun_01abc124",
  "deployment_id": "depl_01xyz",
  "trigger_context": { "type": "schedule", "scheduled_at": "2026-05-09T00:00:00Z" },
  "session_id": null,
  "error": {
    "type": "environment_archived_error",
    "message": "environment `env_01abc` is archived"
  },
  "agent": { "type": "agent", "id": "agent_01ghi789", "version": 3 },
  "created_at": "2026-05-09T00:00:01Z"
}
```

Reading it field by field:

- `type` marks the object as a `deployment_run`.
- `id` identifies this attempt. Use it in `GET /v1/deployment_runs/{deployment_run_id}` to fetch the run alone. The same value appears as `data.id` in a `deployment_run` webhook event.
- `deployment_id` points to the deployment that made the attempt.
- `trigger_context` describes the trigger. Here the type is `schedule`, with the time in `scheduled_at`.
- `session_id` is `null` because no session was created. On a successful run it holds the ID of the associated session.
- `error` explains the rejection of session creation. Its `type` is a category and its `message` is readable text, which in this case names the archived environment.
- `agent` gives the agent's `id` and `version`, which is 3 in this record.
- `created_at` is the timestamp of the record.

Other examples of `error.type` are `agent_archived_error` and `session_rate_limited_error`. Those three values are examples and not a complete list, so code that branches on the type should also handle values it doesn't recognize.